Two siblings read about Anthropic's new model on the day it was announced. Dana, a developer, calls models from her own code. Her brother Eli, a freelance copywriter, pays for a subscription. Each wanted to know whether the model was ready to use.

The answer depended on how they bought access. At announcement, Claude Fable 5 was fully available on the Claude API and on consumption-based Enterprise plans. Dana could therefore use it through the API with the model ID `claude-fable-5`, and an organization on a consumption-based Enterprise plan had full availability as well.

Eli's case was different, because subscription plans were to get Claude Fable 5 in stages. Anthropic's changelog entry pointed readers to the Fable 5 announcement for the schedule, which is where Eli would look for the timing of the staged rollout.